**I keep getting system messages with subtype `informational`. Are these errors, and should I run them through my Markdown renderer?**

They are not errors, and they should be shown as plaintext. In the TypeScript Agent SDK this is `SDKInformationalMessage` (`type: "system"`, `subtype: "informational"`), a generic text banner emitted by the agent loop. It carries warnings, notices and other non-error status lines that Claude Code raises. It also carries hook feedback, for example the reason a `UserPromptSubmit` hook gave for a block.

Display the `content` string as plain text at the `level` the message specifies. That field takes one of four values: `"info"`, `"notice"`, `"suggestion"` or `"warning"`. The message can also include the optional fields `tool_use_id`, `prevent_continuation` and `tag`.